**A finished Claude Managed Agents session shouldn't change anymore, but I still want to look at it later. What do I call?**

Archive it. An archived session stays in place and becomes read-only. Be certain that the work is over first, since archiving is not reversible and the session cannot be made writable again.

Delete is the wrong operation for your goal. It permanently removes the session and takes three other things with it: the event history, the container (the isolated compute instance where the agent's tools ran) and the checkpoints. Deleting cannot be undone either.

With the `ant` CLI, the two operations look like this:

```sh
ant beta:sessions archive --session-id "$SID"   # read-only, irreversible
ant beta:sessions delete  --session-id "$SID"   # permanent removal
```